**Ranked reference: roles given to coding agents and time saved**

Anthropic's 2026 State of AI Agents Report surveyed both the roles that organizations gave AI coding agents and the activities in which they reported saving time.

**Roles, from most to least common**
1. Leading development, with humans in the loop to review code and set strategy: 42%
2. Building complete features with limited human review: 40%
3. Guiding critical architecture decisions: 35%
4. Writing boilerplate code and suggesting snippets: 35% (tied with the role above)
5. Writing small snippets and getting code suggestions: 32%

The most common role was leading development. Enterprises trusted agents with it at 47%, while mid-market companies and startups and SMBs both stood at 39%. For the report, this level of trust signals a meaningful shift in the structure of engineering teams and in how code gets written.

**Activities with reported time gains**

| Activity | Organizations |
|---|---|
| Code generation | 59% |
| Research and documentation | 59% |
| Reviewing and testing code | 59% |
| Planning and ideation | 58% |
| Bug fixing / debugging | 54% |
| Code refactoring / modernization | 54% |
| Codebase navigation | 52% |

The top four activities sit within one percentage point of each other, and only seven points separate the highest from the lowest. Each figure is the share of organizations that reported a time gain in that activity.